**I'm new to auditing our Claude organization and keep seeing IDs that start with "tdev_". What are they, and what event creates them?**

Those are trusted device identifiers. A trusted device is one that can be used to confirm a user's identity for sensitive actions on their account. When someone enrolls a device this way, Anthropic's Compliance API records a `trusted_device_enrolled` activity, which you can read from `GET /v1/compliance/activities`.

The record carries three fields specific to the enrollment. `trusted_device_id` identifies the enrolled device, with values like "tdev_...". `enrollment_method` says how the user confirmed who they were during enrollment. `platform` gives the kind of client that sent the enrollment request.